Claude Platform on AWS is operated by Anthropic, and that is its main distinction from Amazon Bedrock. Bedrock is partner-operated, which means AWS runs the service. On Bedrock, release schedules vary and only a subset of Claude features is offered. Both services involve AWS, so they are easy to confuse, but the operator behind each one is different.